Two questions matter when checking an agent schedule on self-hosted Claude Managed Agents. First, are sessions starting? A scheduled deployment gets paused, and its run refused, if something it uses, a vault for instance, has been archived or is missing; listing the runs with errors through the server API key gives you the errors to work from. Second, is the work getting done? A run counts as successful from the moment its session starts, whatever happens to later model calls, so the answer comes from the session history.